Three different foreign exchange (FX) questions map to three tools in the LSEG Financial Analytics Plugin, all served by the LFA MCP Server. For forward points across all standard tenors, a user lists the curves and then calculates them with `fx_forward_curve` (category `~~fx-curves`). Forward points, outright rates and carry at a specific tenor or date come from `fx_forward_price`. Mid, bid and ask spot rates for an ISO currency pair come from `fx_spot_price`. Those last two share the `~~fx-pricing` category.